**How do I set up a new C# project to call the Claude API?**

*I'm new to .NET and want to try Claude from a console app. What do I create, and what do I install?*

The standard setup for the Anthropic C# SDK takes four steps. Create a console project, add the `Anthropic` package, put your code in `Program.cs`, and run it:

```bash
dotnet new console
dotnet add package Anthropic
# edit Program.cs
dotnet run
```

Between them, the first two commands give you the `.csproj` project file and the package reference to the SDK, so `Program.cs` does not have to declare the dependency itself. After that, your work is in `Program.cs`, where you write the code that sends requests to Claude, and `dotnet run` compiles and runs it.